A developer reading Anthropic's claude-for-legal repository for interview design ideas has seen users abandon her own setup flow when a single "question" hid a wall of sub-items. The law-student plugin's cold-start-interview skill addresses that with a rule on batch size. It reads "Never ask more than 2-3 questions in one turn" as meaning 2-3 answerable prompts, with subparts counted. One question with 5 subparts therefore counts as 5 questions and goes over the limit.

The skill gives Claude a practical test: can the user answer without scrolling? If the questions don't fit on one screen, there are too many. It also tells Claude to prefer structured tap-through questions where possible, because they require neither scrolling nor typing. Under this rule, her long compound question would be split across turns of two or three prompts each.